A site reliability engineer can't get Claude Code to reach his monitoring dashboard's server, and he has started writing curl requests by hand to find out what the endpoint returns.

Claude Code already reports that. When an MCP (Model Context Protocol) server's status is `✘ Failed to connect`, the failure detail is the HTTP status or error code plus any error text the server returned. For a server named `monitoring`, these commands show it:

```bash
claude mcp list
claude mcp get monitoring
```

The first appends the detail to the status line, and the second prints it on an `Issue:` line. Inside a session, the server's detail view in `/mcp` includes the same server-reported text in its `Issue:` row.

Claude Code redacts credential-like text from the detail and never includes the expanded server URL, which can carry secrets. A `✘ Connection error` status gets no detail.